Being able to correct a faulty IP allowlist (beta) from an unlisted network prevents lockout, at a cost: a hijacked admin or owner session could be used to edit the list remotely. Anthropic still recommends keeping this way back in. Claude Enterprise organizations get it for owners by selecting **Allow owners to access this settings page from any IP address** in claude.ai. Claude Platform organizations get it for admins through the Claude Console option **Allow admins to access this settings page from any IP address**.